A data manager planning a multi-site trial expects clinics to write down the same complaint in a dozen different phrasings. She needs the protocol to name one shared vocabulary so the events can be grouped for analysis.

The preliminary protocols produced by Anthropic's clinical-trial-protocol skill specify the Medical Dictionary for Regulatory Activities (MedDRA) for coding all adverse events. The dictionary version has to be stated in the protocol; the skill leaves a placeholder for it and gives 25.1 only as an example, so the version for her study still has to be specified.

Each event is assigned a Lowest Level Term (LLT) and a Preferred Term (PT). A System Organ Class (SOC) is also assigned for analysis. These coding instructions belong to subsection 8.3.5, Adverse Event Reporting, in the skill's Step 4 operations subskill, and the resulting draft is not regulatory advice.